**Hosting sessions that are long-lived but mostly idle**

Deep research may pause and resume over hours, a personal project manager hears from its user only intermittently, and a customer support agent loads ticket history from one interaction to the next. Each of these sessions covers many interactions with idle gaps in between. For such Claude Agent SDK workloads, the container can shut down during the gaps and start again on the user's return, loading its transcript from a `SessionStore` (a durable mirror of transcripts) at startup and writing updates back. Ephemeral containers used this way make up the hybrid session pattern.